Claude Opus 5.6 and Claude Fable 5.2 have identical platform coverage for the compaction and preserved thinking beta, which can keep thinking blocks valid in turns placed after a summary the API wrote. Both are supported via the Messages API on the Claude API, Claude Models on Google Cloud (Google managed), Microsoft Foundry (hosted on Anthropic), and Claude Platform on AWS. Amazon Bedrock lists neither model for the feature, and neither appears for Microsoft Foundry (hosted on Azure).